A customer marketing manager is finishing a newsletter and faces two doubts. Engineering has given a tentative ship date for a feature, and there is a list of open bugs that may or may not belong in the email. For customer updates, the stakeholder-update skill in Anthropic's product-management plugin advises honesty about timelines without overcommitting: "Later this quarter" is better than a date that might be missed. The tentative date therefore gives way to the looser phrase. On the bugs, the skill sets two conditions, and both must hold. A known issue is mentioned only if it affects customers and the team has a resolution plan for it. A bug that customers never encounter stays out of the newsletter, and so does one that has no plan yet.